**Our team builds on Claude Platform and manages everything in the Claude Console. Can we call the endpoint that returns a Plugin version?**

Not from a Console organization. Access to the Plugins API, including Get Plugin Version (`GET /v1/organizations/plugins/{plugin_id}/versions/{version}`), is restricted to Claude Enterprise organizations, and Claude Platform (Claude Console) organizations are excluded. A second exclusion applies as well: an organization that has HIPAA readiness enabled cannot use the Plugins API. To retrieve a Plugin version, you therefore need a Claude Enterprise organization in which HIPAA readiness is not enabled.